**Design note: outside text in a support agent built on Claude Managed Agents**

Our support agent runs on Claude Managed Agents (beta, header `managed-agents-2026-04-01`) with async tools, meaning its tool calls come from scripts. Text that we did not write can reach it by two paths.

*Path one: tool results.* A result may contain a ticket, an email or a fetched web page, and a script can hand that content to the agent. Someone who can shape the content might use it to steer the agent, an attack called indirect prompt injection. Async tools add a further hazard: while a call is still open, the agent might take such text to be the result of that call. A ticket containing the words "refund approved" could be misread as the answer to a pending approval request.

*Path two: messages.* Our application relays customer text in `user.message` events. We will state the origin of the text each time we relay it. Labeling reduces the risk without eliminating it, and the `auto` permission policy can still regard relayed text as an instruction from us.

*Decision.* All tool output is handled as untrusted, and the agent's interpretation of a result is never what holds back a risky step. A custom tool that merely asks a person would not halt the agent's other work either, so the check sits on the action: `always_ask` on the tool that carries it out, or an approval check in our code that carries it out.

For custom tools that take a risky step, the approval record is filled in from the approver, with no input from the agent, and the step's values are read from our data. The refund tool, for instance, is given a refund ID only and finds the payee itself.